# Worked example: one automatically raised spend limit, three endings

A Claude Enterprise member has a monthly per-user limit of $300.00. In the Claude API this is a `spend_limit` object: a cap on metered spend for a single `scope` and `period`, with an ID of the form `spl_...`. Its `amount` is in the minor unit of the organization's billing `currency`, so it reads `"30000"` in USD. (An `amount` of `null` would mean no numeric cap at that scope, and the effective report would show whether some limit still applied.)

The member hits the cap and asks for more, and the organization's auto-approval setting grants the request. Suppose the fixed raise is $100.00. The request's `resolution` becomes:

```json
{
  "type": "auto_approval",
  "amount": "40000",
  "currency": "USD",
  "increase_amount": "10000"
}
```

The raise covers the rest of the month. The limit now has a read-only `auto_raise` with an `expires_at`, a field that only a Claude Enterprise member's per-user limit can have filled in.

**Ending 1: nobody touches the limit.** Anthropic reverts it some time after `expires_at`.

**Ending 2: an admin sets `"40000"` again.** The amount is unchanged, so the raise stays and the revert still happens.

**Ending 3: an admin sets `"45000"` before the revert,** through the API or in claude.ai. The raise is over permanently. `auto_raise` becomes `null`, and the limit is not reverted. If the admin then changes their mind and writes `"40000"`, the raise does not come back, and no revert is attached to that amount.

Ending 3 affects only that raise. In a later period, another automatic approval can begin a new raise on the same limit.